The terminal was the technical barrier that kept Airtree, a venture capital firm, from extending early gains to everyone. According to Partner Jackie Vullinghs, a few employees had taken to Claude Code during the winter break and were dramatically more productive after building Skills to automate routine work, but onboarding all staff to the terminal seemed difficult. What removed the barrier, Vullinghs said, was the accessible user interface of Claude Cowork, which came out in January and was easy for the team to pick up.